After an encryption alert, a script at a real-estate listing service asks Anthropic whether the company's key works, sees a good answer and closes the ticket. One workspace keeps failing anyway.

The script follows up `external_key.failed` from organization webhooks (beta, Claude API) by calling `POST /v1/organizations/external_keys/{external_key_id}/validate` for the customer-managed encryption key (CMEK). The response's `status` needs three branches:

- `failure`, with an `error` message that says to try again: follow the message and validate once more.
- `failure`, with any other message: move to CMEK troubleshooting for the fix.
- `success`: go on to check each workspace that uses the key.

The last branch is the one the script skipped. Validation tests one workspace at most, and the key management service might refuse the others. An AWS key policy that lists workspaces is one way this happens.